**How do I keep one authorization service working for both 0.20.0 and a rollback?**

*We're moving self-hosted Claude Managed Agents to 0.20.0 but want the option to back out. Our own authorization service, which replaces the built-in roles, sits behind a proxy that inspects headers. What lets it serve either release?*

Make it understand both releases before you upgrade the servers:

- **New action names:** Add them to your rules and grants. Search the new archive's documentation for `authorizer@v1` to find the table of names.
- **Old action names:** Keep them for as long as you might roll back, because the old release still uses them.
- **Interface header:** If the service or that proxy checks `X-Cma-Extension-Interface`, have it accept both versions.